"We're all in one building, so why ask about the time five times?" says a plant manager who has an ERP connector and a folder of exports. Part 1 of the time interview in the Claude for Manufacturing plugin's `onboarding` skill tells Claude to ask about clocks per data source, not once for the plant. That covers each source in the export folder and each live connector. Different systems record time differently, and a plant person will not have thought about it, so Claude is told to ask concretely. There are two questions for every source: what timezone are this system's timestamps in, and does the timestamp carry its zone or is it bare? Both answers are recorded per source.